A reviewer who needs a complete non-text file, or the settings in force for a Claude Enterprise organization, needs richer data than an inline prompt check offers. Inference hooks are that inline check: they pass each governed prompt to your organization's AI security server before inference. The fuller material comes from Anthropic's Compliance API. The tradeoff is timing, since the Compliance API fetches records after the fact and does not deny a prompt in real time.